# Forum answer: "Is it safe to pass `JsonSchemaLocalValidation.NO`?"

**Question.** I use structured outputs (JSON responses described by a schema) with the Claude Java SDK. A colleague added `JsonSchemaLocalValidation.NO` to our request. Did we just lose schema checking?

**Answer.** You lost one of two checks. When you hand a class to `outputConfig(Class<T>)`, the SDK generates a JSON schema from it, aiming at the subset of JSON Schema that structured outputs support, and the same method then validates what it generated. That is local validation: it happens inside the SDK, with no request sent. Remote validation is separate. The API validates the schema when your request arrives, and your colleague's argument switches off only the local check.

The switch exists for compatibility issues. An outdated SDK version can make local validation refuse a schema that remote validation would accept. If that is what your colleague hit, the argument is being used as intended. A complete setup looks like this:

```java
import com.anthropic.core.JsonSchemaLocalValidation;
// ...

static class BookList {
    public List<String> books;
}

void main() {
    StructuredMessageCreateParams<BookList> createParams = MessageCreateParams.builder()
        .model(Model.CLAUDE_OPUS_5_6)
        .maxTokens(2048)
        .outputConfig(BookList.class, JsonSchemaLocalValidation.NO)
        .addUserMessage("List some famous late twentieth century novels.")
        .build();
}
```

The first argument to `outputConfig` names the class that supplies the schema, and the second disables the SDK's own check. The builder's result is typed as `StructuredMessageCreateParams<BookList>`.

The trade-off is timing. With local validation on, a schema problem can surface before anything is sent. With it off, the first check of the schema happens when the API receives the request.